"We signed a BAA, so we're covered," says a manager at a physical therapy practice group. Its visit-summary tool runs on Claude Platform on AWS in an organization that processes patients' health records, and the developer has been asked to add Anthropic's safeguards program.

The agreement does not help. On Claude Platform, Claude Platform on AWS, and Claude Models on Google Cloud (Anthropic managed), accepting the terms gives access to Enterprise Frontier Safeguards (EFS, in beta) only to organizations that don't process protected health information (PHI). A Business Associate Agreement (BAA) with Anthropic leaves that rule unchanged. Moving the tool to another cloud is no escape either: with a BAA, EFS is not currently available on Amazon Bedrock or on Claude Models on Google Cloud (Google managed).